**Why an ELA lesson plan may carry a disclaimer footer**

A disclaimer footer is added to an English language arts lesson plan when the Learning Commons Knowledge Graph is not connected, in which case Claude works from its best knowledge of the standards. With that standards connector available, the instruction differs: Claude follows the ELA guidance in `references/learning-commons-kg.md`. Both paths belong to the standards grounding rule of the Claude for Teachers skill `k12-lesson-plan-creation`, whose ELA reference points to "Step 2 — Ground in standards" in SKILL.md.